**My design system from claude.ai/design shows a Standalone tag in Claude's settings and I can't pick it from the + menu. Is it broken?**

It isn't broken. The Standalone tag in Settings > Design systems means the design system hasn't been migrated from standalone Claude Design yet, and Claude can't use it in conversations until it is. The migration starts from the Artifacts page. If you can't find where to start it, someone in your organization may already have run it, so check Settings > Design systems to see what came over. Design systems could also be off for your organization, in which case an owner turns them on under Organization settings > Artifacts. The feature is in beta on Pro, Max, Ultra, Team and Enterprise.